**Troubleshooting: the CLI, the model and MCP connections in the Python Claude Agent SDK**

**Symptom: setup instructions say to install Claude Code separately before using the SDK.**
Those instructions may predate version 0.1.8. From that release, the Python Claude Agent SDK package included Claude Code by default, which removed the separate installation requirement.

**Symptom: the project needs a particular Claude Code build instead of the bundled one.**
Set the `cli_path` field in the options. Version 0.1.8 named this field as the way to use a separately installed build. A related feature came one release earlier: version 0.1.7 added support for a locally installed Claude CLI at `~/.claude/local/claude`, which enabled development and testing with custom Claude CLI builds.

**Symptom: a session needs to survive the primary model being unavailable.**
Check that the SDK is at version 0.1.7 or later. That release added automatic fallback model handling, for improved reliability and parity with the TypeScript SDK. When the primary model is unavailable, the SDK automatically uses a fallback model. This also matters when diagnosing results, since a run during such an outage may have been served by the fallback model rather than the primary one.

**Symptom: tools from an MCP server seem to be missing.**
MCP, the Model Context Protocol, is the open standard through which servers supply tools to an agent. Start by checking whether the server connected. Version 0.1.23 added a public `get_mcp_status()` method to `ClaudeSDKClient` that queries MCP server connection status. Code that read the client's private internals to get this information can switch to the public method.